Cutting Claude API spend calls for both analysis and edits, so a finished cost pass hands over one of each. The analysis shows where tokens are spent and which levers are worth using. The edits put those levers into the project, or describe them as proposals where measurement runs weren't approved. These outputs, named "the cost profile and plan" and "the changes", are what the `/claude-api cost-optimize` workflow ends with.